**Q: I assumed `ant profile set` works like an upsert, so I could define a brand-new profile just by setting its workspace. Is that how it behaves?**

No, it never creates a profile. In the `ant` CLI for the Claude API, a profile is a saved set of settings and tokens, and `ant profile set` edits config keys only on one that already exists. Editable keys include `workspace_id`, `base_url` and `organization_id`:

```sh
ant profile set workspace_id wrkspc_01... --profile <name>
```

For a new profile, run `ant auth login --profile <name>`, which creates it if it is missing. After editing an existing profile's target, log in again under that profile, because credentials already issued are not rebound by the edit.